English is the default transcript language in Zoom RTMS, with value 9, `LANGUAGE_ID_ENGLISH`. It is one of 37 entries numbered alphabetically from Arabic (0) to Vietnamese (36). Cantonese is 2, Chinese (Simplified) is 4 and Chinese (Traditional) is 5, and French is split into Canada (12) and France (13). German is 14, Hindi 16, Japanese 20, Korean 21, Portuguese 25 and Spanish 28. None/auto-detect uses -1, `LANGUAGE_ID_NONE`. The Zoom plugin's `rtms` skill in anthropics/knowledge-work-plugins calls this enum `RTMS_TRANSCRIPT_LANGUAGE`.